A developer who knows that users of a Claude API application wait too long still has to find out which part of the wait is responsible. The response may be slow to start, slow to show anything usable, slow to complete, or slow to arrive once it has begun. Those four possibilities have names: time to first token, time to first visible output, time to finish, and output speed. All four serve one unit of judgment, the completed task as experienced by the people waiting on it.